**Before I build my own logging to count tokens per region, does Claude Platform already report this?**

It does. The Usage and Cost Analytics API lets you track both usage and costs by inference geo, the data residency setting that determines where Claude model inference runs. The two geos are `"us"`, for US-based infrastructure only, and `"global"`, for any available geography.

Splitting the numbers this way matters because the geos are priced differently. On Claude 4.6 and later models, US-only inference is billed at 1.1x the standard rate for input tokens, output tokens, cache writes and cache reads, while global routing uses standard pricing. Rate limits, by contrast, are shared across all geos.